**Q: People on my team keep saying "just use MCP" when we talk about hooking Claude up to our data. What is it, in plain terms?**

MCP stands for Model Context Protocol. It is a communication layer that supplies Claude with context and tools. Its practical point is that you don't have to write a pile of tedious integration code to make those things available. If you want Claude to work with an outside service such as GitHub, your application connects through MCP to a server built for that service, called an MCP server, where the tools have already been implemented. Your teammates are suggesting that you reuse that work instead of coding each integration by hand.